**Q: My team has both juniors and very experienced people. My understanding is that Sentry's Seer helped both groups, just in different ways. Is that accurate?**

It is, according to Anthropic's case study on Sentry. Seer, Sentry's AI debugging agent, supported junior developers through complex issues that would typically require extensive system knowledge. Senior engineers got quick summaries, which let them skip hours of context review and go straight to validating Seer's analysis. Indragie Karunaratne, Sentry's Senior Director of Engineering, AI/ML, explained it this way: “Seer leverages Claude’s ability to quickly and accurately extract relevant patterns out of multimodal telemetry data. Developers can stay focused on using their domain context to validate the analysis rather than manually combing through events.”